**Q: Our External Storage isn't on S3, and `setup_template_version` comes back null in the Anthropic Terraform provider. I figure that's expected?**

Yes, that's expected. On the `anthropic_beta_external_storage` data source, `setup_template_version` is null if no version was recorded, and the documentation gives two examples: storage not yet activated, and storage not on S3.

When the attribute does have a value, it is the version of Anthropic's setup template whose IAM role names the storage was found to use at activation. Activation is the step in which Anthropic checks the bucket. The attribute is a read-only string, so it reports what was recorded and isn't something you set.